Misspelled key names keep tripping up Darnell, a platform engineer who maintains his team's Claude Code configuration by hand. He wishes his editor would suggest keys and underline mistakes as he types.

One line in a Claude Code settings file gives him that. The `$schema` key points to the published JSON schema for Claude Code settings:

```json
{
  "$schema": "https://json.schemastore.org/claude-code-settings.json"
}
```

With this line in place, he gets autocomplete and inline validation in VS Code, Cursor, and any other editor that supports JSON schema.

The schema can lag behind the newest Claude Code CLI releases. If Darnell adds a recently documented key and his editor shows a validation warning, the warning doesn't mean his configuration is invalid. To list the entries that Claude Code itself rejected, he can run `claude doctor`.